**Q: What command does the agent use to capture the Canopy UI, and how does it look at the picture afterwards?**

The Canopy build plan, in Anthropic's archived `riv2025-long-horizon-coding-agent-demo` repository, has the agent use the Playwright CLI, creating the per-issue folder first:

```bash
mkdir -p screenshots/issue-$ISSUE_NUMBER && npx playwright screenshot http://localhost:6174 screenshots/issue-$ISSUE_NUMBER/<name>-<hash>.png
```

For a different viewport, the plan adds `--viewport-size="1280,900"` after `screenshot`, and for a capture of the whole page it adds `--full-page`:

```bash
npx playwright screenshot --full-page http://localhost:6174 screenshots/issue-$ISSUE_NUMBER/<name>-<hash>.png
```

To view the result, the agent uses the Read tool on the `.png` file. The dev server has to be running at `http://localhost:6174` before any of these commands.